**A second cluster needs a second issuer**

A multiplayer game studio moderates chat with the Claude API from pods in one EKS cluster, authenticating with cluster-signed tokens. The team now adds a second cluster and hopes the existing registration will cover it.

It won't. Workload Identity Federation requires one federation issuer per EKS cluster, because every cluster has a unique OIDC issuer. The registered `issuer_url` has to be identical to the `iss` claim in the service-account token that Kubernetes projects into the pod.

The developer looks up the new cluster's URL with the AWS CLI:

```bash
aws eks describe-cluster \
  --name <cluster-name> \
  --query "cluster.identity.oidc.issuer" \
  --output text
```

The result has the form `https://oidc.eks.us-west-2.amazonaws.com/id/6FA42E7BFDE8549CB...`. She copies it character for character into the `issuer_url` of a new issuer, leaving the first cluster's issuer in place.